**Two blocks with the same `tool_use_id` can't share a message**

A database migration finishes, and the last `user` message already answers that call with `status: "running"`. Putting the outcome next to it as a second block isn't an option, because the Claude Messages API allows a message only one result for each call. With async tools, the application inspects the message and chooses from what it finds. With no block for the call, it adds one. With the first running result, it replaces the block with a final result or holds back a running one. With a progress update, it merges the two outputs. All of these choices follow from the one-result-per-call rule.